A solutions architect is sketching how a contract-question workflow is put together. He assumes there are separate helpers for planning, sorting results and writing the answer, and he wants the full list.

The list has one entry. In the Contract Reasoning skill of Anthropic's experimental Claude for Healthcare plugin, reader agents are the only subagents in the design, and they are spawned as plain typed Agent calls. The session the user talks to runs the rest of the flow from `SKILL.md`, including the plan, triage and chat answer.

Readers come in two definitions, `documents-reader-mcp.md` and `documents-reader-cli.md`. They run only for the rescue pass and on surfaces without a `claude` CLI. If the readers are missing, the sweep instructions refuse to substitute a general agent, because a substitute would carry none of the readers' tool restrictions.